Code that builds request bodies and parses responses for the first-party Claude API keeps the same shapes after a move to Anthropic's AWS-billed platform. The edits lie elsewhere: point to a different base URL, authenticate differently, and send `anthropic-workspace-id` on inference and resource requests. In the Anthropic SDK, a dedicated client class (beta) covers the platform. Shapes stay the same because Claude Platform on AWS exposes the Claude API at `/v1/{endpoint}`, although certain platform features aren't identical.